**Reviewing a teammate's agent definition for Claude Managed Agents. What should the block that enables dynamic workflows look like, and is it a bug that a roster is configured too?**

Compare the teammate's block against this shape:

```
multiagent: {type: "multiagent_20261001", workflows: {type: "enabled"}}
```

There are two `type` fields to verify. The outer one, on `multiagent`, is `"multiagent_20261001"`. The inner one, on `workflows`, is `"enabled"`.

The roster isn't a bug. Dynamic workflows, in which the agent runs many agents in phases as a background run, can be combined with a roster of agents. While you're reviewing, also check the agent's system prompt for the line that tells it when to start a workflow run, since that line accompanies this configuration.